**Memo to a new teammate: how we think about Agent Skills**

Welcome aboard. You asked why our Claude integration keeps so little text in its prompts, and the answer is Agent Skills.

Start with the physical picture. Claude operates in a virtual machine with filesystem access, and a Skill is a directory inside it. The directory holds instructions, executable code, and reference materials, arranged much like the onboarding guide we handed you on Monday. That arrangement gives Claude capabilities beyond what prompts alone can supply.

Because the material lives in files, Claude doesn't have to take it all in at once. It loads information in stages as the work requires, an approach called progressive disclosure. A Skill can contain three types of content, and each one loads at a different time, so context isn't spent upfront.

Here is the rule for deciding where your guidance goes. If you are asking for something once, write a prompt, which is a conversation-level instruction for a one-off task. If you notice yourself explaining the same workflow, background, or best practice in conversation after conversation, put it in a Skill. You create it one time and it loads on demand.

Keep in mind that Skills compose. Each one tailors Claude to a domain-specific task, turning a general-purpose agent into a specialist, and several can be combined for a complex job with many steps. Our release process, for example, uses one Skill for changelog conventions and another for the announcement format.

When you are ready to package some of our organizational knowledge as a custom Skill, you have three routes:

1. Create it in Claude Code.
2. Upload it through the Skills API.
3. Add it in claude.ai settings.